**Change request: update the policy engine before the 0.20.0 server upgrade (self-hosted Claude Managed Agents)**

*Scope.* Our deployment decides access with our own authorization service, also called a policy engine, in place of the built-in roles. Deployments that use the built-in roles don't need this change.

*Reason.* Release 0.20.0 renames some of the actions that our rules allow or deny, and it splits others into narrower actions. A rule that denies an old name does not deny the new one, and nothing reports the gap. If the servers are upgraded first, callers can receive more access than we intend.

*Work items, all completed before the servers are upgraded:*

1. Add the new action names to every rule and grant. The table of names is in the new archive's documentation, found by searching for `authorizer@v1`.
2. Review each rule that matches actions by a pattern. A rule that allows every `list` action, for example, lets people read each other's memories in 0.20.0.
3. Change `auth.server/authorizer@v1` to `auth.server/authorizer@v2` in the new release's settings, which are `server.config` on Kubernetes. Leave the running release's settings alone: 0.20.0 doesn't start with `@v1`, and the old release accepts only `@v1`.
4. Check whether the service or its proxy inspects the `X-Cma-Extension-Interface` header. If either does, make it accept both versions.

*Out of scope.* This request removes no old action names. The old release still uses them, so they stay in the rules for as long as we might roll back.

*Acceptance.* Each deny rule covers the old name and its new name or names, and each pattern rule has been reviewed against the new names.